**Q: I changed how the Anthropic Ruby SDK builds a request, and my test only calls WebMock's `assert_requested`. That's an assertion, so it should be enough?**

Not on its own. The anthropic-sdk-ruby suite enables `prove_it!`, which requires every test to assert something, and because plain `webmock` is loaded, `assert_requested` alone doesn't count towards it. The CLAUDE.md guide wants request-shaping code tested against the exact wire request, in one of two ways: `assert_requested(…) { |req| … }` paired with a real `assert_*`, or a capturing middleware passed as `request_options: {middleware: ->(req, nxt) { … }}`. Streaming tests serve literal SSE (server-sent events) bytes and check `accumulated_message`.